**Moving a customer's existing traffic under EFS**

A customer may already send traffic through your platform without having a workspace linked to them. To set them up with Enterprise Frontier Safeguards (EFS) and their own bucket on Claude Platform, make a fresh workspace and shift that traffic over. With the Admin API, setting `user_profile_id` to the customer's user profile ID at creation establishes the link. Different steps apply if a link to the customer exists already. The result of this path is the customer's new linked workspace.